An engineer on a contract-drafting tool has run out of things to check. The law firm she is charging shows as **Linked**, the request uses the right credential, and the firm says it pays Anthropic directly with billing set up. The Claude API still answers `403 user_profile_not_billable`.

For linked billing, the Claude Platform OAuth beta feature that bills requests to a customer's Claude organization, the last of this error's four causes is something only Anthropic can see. It fits when the customer shows as **Linked** and the request is correct.

She sends the ID of a refused request to Anthropic support, or to her Anthropic account team if she has one. The ID is in the `request-id` response header on `/v1/messages` and in `x-request-id` on `/v1/chat/completions`. Logging that ID and the whole `error.message` for each refusal keeps it at hand.